During a device study, a coordinator hears from a participant that his long-standing back pain has become worse since enrolling. Nobody thinks the device caused it, and she is unsure whether it counts as something to record.

Under a protocol drafted with Anthropic's clinical-trial-protocol skill (healthcare plugin, anthropics/healthcare), it does. For Section 8.3.1 the skill uses the ICH-GCP definition of an adverse event (AE): any untoward medical occurrence in a participant administered a pharmaceutical product or medical device, whether or not related to treatment. This includes unfavorable signs, symptoms or disease temporally associated with use of the intervention. The skill also states that worsening of a pre-existing condition is an AE. The back pain therefore qualifies even with no suspected link. Section 8.3.1 also has Claude list 5-10 anticipated AEs and explain how to tell AEs from expected disease symptoms.